**When is a multiagent session in Claude Managed Agents actually worth it?**

Three kinds of work benefit most from a multiagent session, the Managed Agents (beta) setup in which a coordinator agent delegates to subagents that each run in their own context-isolated thread. The first is research spread over several sources, which subagents can cover in parallel. The second is heavy reading: a subagent digests the material in its own context window and returns only a report, so the coordinator's context does not fill up. The third is work that calls for specialists. Instead of one agent loaded with every tool, you define several agents with narrow prompts and small tool sets, such as a read-only reviewer that has only `read`, `glob` and `grep` enabled.